# How to Write the SKILL.md File

These points follow skill-creator, the skill-writing guide whose original text is kept in the plugin-dev plugin of anthropics/claude-plugins-official. `SKILL.md` is the one file that every skill must have; the `scripts/`, `references/` and `assets/` directories are optional.

**Include both required parts.** The file needs YAML frontmatter with `name` and `description`, and it needs Markdown instructions. The frontmatter of skill-creator itself looks like this:

```yaml
---
name: skill-creator
description: Guide for creating effective skills. This skill should be used when users want to create a new skill (or update an existing skill) that extends Claude's capabilities with specialized knowledge, workflows, or tool integrations.
license: Complete terms in LICENSE.txt
---
```

**Make the metadata specific.** The `name` and `description` determine when Claude will use the skill, so state precisely what it does and when to use it. Write in the third person: "This skill should be used when..." instead of "Use this skill when...".

**Keep only the essentials in the body.** SKILL.md should hold essential procedural instructions and workflow guidance. Move detailed reference material, schemas and examples into files under `references/`, unless the information is truly core to the skill. Put a piece of information in one place or the other, never in both.

**Add search help for big files.** If reference files are large, meaning more than 10k words, include grep search patterns in SKILL.md.

**Respect the order of work.** Writing the file is part of creating a skill, and skill-creator tells Claude to follow its "Skill Creation Process" in order, skipping a step only when there is a clear reason that it does not apply.